A technology reporter is writing about how large banks hunt for weaknesses in their software before attackers do. She needs a named institution that has put advanced AI models to that use, and she wants to know where the work was first made public.

Anthropic's November 9, 2026 article on JPMorganChase supplies both. According to Anthropic, JPMorganChase's security team used Anthropic's frontier models to find and fix vulnerabilities faster. Vulnerabilities are flaws in software that could be exploited. Anthropic said it had first described this work in Project Glasswing, so that is the earlier reference she can follow. The claim is Anthropic's own, and the article counted cyber defense among the areas into which JPMorganChase's use of Claude had grown over the previous year.